**How does the Claude add-in know which models our gateway offers?**

*Curious how this works. We run an Anthropic-format LLM gateway, and I noticed Outlook doesn't show everything the gateway lists. Is the list hard-coded somewhere?*

With `gateway_api_format: anthropic`, the list comes from your gateway. The Claude Office add-in (Claude for M365) discovers the available Claude models by calling `GET /v1/models`. It makes that call at sign-in and again each time the pane loads.

What you saw in Outlook can be expected behavior: Claude for Outlook offers only the listed models that it supports. Outlook requires Claude Opus 4.7 or later, or Claude Sonnet 5 or later, to be available on your connection path.